Three skills in the Windsor.ai for Social Ads plugin for Claude, linkedin-ads, pinterest-ads and snapchat-ads, each come with a list of performance metrics. The linkedin-ads skill covers metrics such as spend, impressions, clicks, CTR (click-through rate), CPC (cost per click), conversions and leads. For pinterest-ads the list includes CPM (cost per thousand impressions), reach, frequency, conversions and checkouts. For snapchat-ads it includes swipes, swipe-up rate, video views and purchases.